A conversation can lose its reasoning when it passes between models, though only some switches have that effect. This is relevant to any Messages API application adopting Claude Haiku 5.5 that has more than one model serving the same conversation. The component that reassigns the conversation, whether a router or a fallback, should continue to send the entire history after the model switch.